**`client.messages.create` on the `AnthropicGoogleCloud` client**

`AnthropicGoogleCloud`, imported from the `anthropic` Python package, sends Messages API requests to Claude Models on Google Cloud (Anthropic managed). The client is in beta. This call asks Claude Opus 5.6 for up to 1024 tokens:

```python
from anthropic import AnthropicGoogleCloud

client = AnthropicGoogleCloud()

message = client.messages.create(
    model="claude-opus-5-6",
    max_tokens=1024,
    messages=[{"role": "user", "content": "Hello, Claude"}],
)
print(message)
```

If you have a zero data retention (ZDR) arrangement, check that it applies to Claude Opus 5.6 before calling that model.